**Checking rate limits from a shell with an API key**

With an API key stored in the environment variable `ANTHROPIC_API_KEY`, one curl command shows the Messages API rate limits of your organization. The key travels as a bearer token, and the `anthropic-version` header may be included or left out. The request goes to the Claude API endpoint `GET /v1/organizations/rate_limits` on `api.anthropic.com`.

```bash
curl https://api.anthropic.com/v1/organizations/rate_limits -H 'anthropic-version: 2026-10-21' -H "Authorization: Bearer $ANTHROPIC_API_KEY"
```